"Limit of 2 certificates reached" appears in claude.ai while a brewery's IT lead works on the link between Claude and a keg-inventory MCP server. One of the two entries expired a while ago and signs nothing, so she assumed that it no longer took up a slot.

It still does. An MCP tunnel in Claude Enterprise holds at most 2 certificate authorities (CAs), which sign the server certificate that identifies the proxy to Anthropic. Every CA that isn't revoked counts, expired ones included.

Revoking an unused CA is one of the tunnel's setup repairs, and a revoked CA stops counting toward the maximum. The setup component of the tunnel stack can add, view, and revoke CAs with a setup token, which an Owner or Primary Owner creates in claude.ai for 1 or 7 days. She should leave the working CA alone.